**Worked example: a pre-commit security check in Claude Code**

A developer has finished a large change to a web application. It adds a search page backed by a database query, a login check, and a new third-party package. The recommended practice for Claude Code is to run `/security-review` before committing significant changes, and this change qualifies.

She opens a terminal in the project directory and starts a session:

```
claude
```

The "Code" tab of Claude Desktop would have worked as well. In the session she enters:

```
/security-review
```

Claude analyzes the codebase and identifies potential security concerns, explaining each one in detail. The patterns that the command checks for map onto her work:

- The database query is relevant to SQL injection risks.
- The search page is relevant to cross-site scripting (XSS), meaning client-side script injection.
- The login check is relevant to authentication and authorization flaws in access control.
- The search input is relevant to insecure data handling, meaning validation and sanitization problems.
- The new package is relevant to dependency vulnerabilities, which are known issues in third-party packages.

She reads the explanations and then asks Claude to implement the fixes directly, without leaving her workflow and while the issues are easiest to resolve.

Her repository holds production code, so her team has followed the other recommendation and configured the Claude Code security review GitHub action on it. That action checks pull requests for the same five patterns. The team can also consider adjusting its filtering rules to suit their security requirements and codebase. A colleague still reviews her pull request manually, because automated review complements that step and does not replace it.